**Q: My Claude Managed Agents session hit its budget and paused. I sent `user.interrupt`, got no error, and my code is still waiting for the event to echo back. Where is it?**

It won't arrive. A `user.interrupt` sent while the session is paused at its budget is accepted and ignored, and it never appears on the event stream. Normally an interrupt shows up twice, first with `processed_at` as `null` (queued) and then with a timestamp (processed). In the budget-paused case you get neither copy. Any logic that waits for the echo, such as a pending indicator on a stop button, needs to handle this case without relying on the stream.